**If outside companies handle Claude's identity checks, who really decides what happens to my data? Can they do whatever they like with it?**

Anthropic decides. For identity verification on Claude, Anthropic is the data controller, which means it sets the rules for how your verification data is used and how long it is kept.

The fraud prevention partners Anthropic works with are limited by contract. They may use your data only to provide and support verification and fraud prevention, and they must protect it with industry-standard security controls. Anthropic's Privacy Policy has the full details on how it handles personal data.